For an amateur astronomy planner, a developer wrote one handler that glues together small fragments of everything Claude streams. The command that computes planet rise times shows up piece by piece, but its printed table never appears.

With `"stream": true` on the Claude API, the code execution tool delivers input and results differently. The input to a sub-tool such as `bash_code_execution` streams as `input_json_delta` events carrying `partial_json`. Each result block arrives whole in a single `content_block_start` event:

```sse
event: content_block_delta
data: {"type": "content_block_delta", "index": 1, "delta": {"type": "input_json_delta", "partial_json": "{\"command\": \"python analyze.py\"}"}}

event: content_block_start
data: {"type": "content_block_start", "index": 2, "content_block": {"type": "bash_code_execution_tool_result", "tool_use_id": "srvtoolu_xyz789", "content": {"type": "bash_code_execution_result", "stdout": "   A  B  C\n0  1  2  3\n1  4  5  6", "stderr": "", "return_code": 0, "content": []}}}
```

The planner needs two paths: accumulate `partial_json` for the command, and read `stdout` straight from the start event of the result block.